**Letting Claude Code edit a project for Anthropic Python SDK v1**

A solo founder named Priya has forty Python files that call the Claude API through a `0.x` release of the Anthropic Python SDK. She has begun searching them one at a time for old imports and removed arguments, and she expects to lose the afternoon. She already uses Claude Code for her daily work.

For Claude Code users, the fastest route from `0.x` to v1 is to hand over the edits. Priya installs the new version:

```sh
pip install --upgrade "anthropic>=1,<2"
```

Then, in Claude Code inside her project, she runs:

```
/claude-api upgrade python
```

Claude Code makes the changes, and her part is to review the resulting diff. As a second check she can run `pyright` or `mypy`, since a type checker reports almost every v1 breaking change as an error.